**If our encryption key goes away, does Claude API traffic stop instantly?**

We attached our own KMS key to a Claude Platform workspace. How fast do things break if the key becomes unusable?

**Answer:** Not necessarily at once. A customer-managed key (CMEK), the key you hold in AWS KMS, Google Cloud KMS, or Azure Key Vault, can become unusable to a workspace in two ways: you revoke or disable it, or your key management service can't be reached. Either way, requests can keep succeeding for up to an hour, and after that requests to the workspace fail. For revocation or disabling, that timeline applies if the key has already taken effect, which can take up to a day on a workspace that was serving traffic when you attached it. CMEK access comes through Enterprise Frontier Safeguards (beta) or Enterprise Data Controls.